Where does a team look to read how Claude Fable 5.2 was evaluated for safety, or what deployment decisions were made for Claude Mythos 5.2? One document from Anthropic answers both questions, so there is no need to search for a second one per model name. That document is the system card that Fable 5.2 and Mythos 5.2 share.